**Five optional settings for web search on a Bedrock agent**

Web search for a Managed Agents agent on Amazon Bedrock can be adjusted in five ways through the Anthropic Terraform provider. An operator can limit results to chosen domains (`allowed_domains`), exclude domains (`blocked_domains`), switch the tool on or off (`enabled`), decide whether calls need confirmation (`permission_policy`) and localize results (`user_location`). None of the five is required. They all sit in the `anthropic_beta_bedrock_agent` resource, under the path `tools.agent_toolset_20260401.configs.web_search`.

```terraform
web_search = {
  blocked_domains   = ["ads.example.com"]
  permission_policy = { always_ask = {} }
}
```